# Code Review: Porting `run_agent` from the Async Multi-Agent Recipe

A teammate rewrote the agent loop from the Claude Cookbook's async multi-agent orchestration recipe (Anthropic Python SDK, `asyncio`). The original is `run_agent(hub, name, system, first_user_turn, tools=None, extra_dispatch=None, max_turns=20)`, a tool-use loop over `client.messages.create` with `max_tokens=2048`. The port contained this code:

```python
if resp.stop_reason != "tool_use":
    return "".join(getattr(b, "text", "") for b in resp.content)
...
elif block.name == "wait_for_message":
    await hub.event[name].wait()
    out = "woke: new messages"
else:
    out = await extra_dispatch[block.name](block)
```

**Stop reasons are merged.** The recipe returns text only on `end_turn`, after marking the agent `"done"`. It continues on `tool_use` and raises a `RuntimeError` for anything else. The port passes off unexpected stops as answers.

**The wait is unbounded.** Restore the recipe's version:

```python
hub.status[name] = "idling"
try:
    await asyncio.wait_for(hub.event[name].wait(), timeout=60)
    out = "woke: new messages"
except TimeoutError:
    out = "woke: 60s timeout"
hub.status[name] = "active"
```

**Unknown tools break the loop.** The original checks `block.name in extra_dispatch` before awaiting the async handler, and otherwise returns `f"error: no dispatch for {block.name}"` as the tool result.

**Status bookkeeping is missing.** The shared `Hub` keeps a status entry per agent beside its inbox list and `asyncio.Event`. An agent becomes `"active"` through `register(name)`, or through `new_name(prefix="helper")`, which generates a numbered name like `helper1` and registers it. The loop should then set `"crashed"` and re-raise on any exception. When `max_turns` runs out, it should set `"done"` and return `f"[{name} hit max_turns={max_turns}]"`.